**Defining client tools in the Claude Messages API**

A client tool is a function that runs in your own code and that Claude can ask you to call. You declare client tools in `tools`, a top-level parameter of the request. Every definition carries three fields.

The `name` identifies the tool and must match the regex `^[a-zA-Z0-9_-]{1,128}$`. That pattern permits 1 to 128 characters drawn from letters, digits, underscores and hyphens, so spaces and dots are ruled out. The `description` is detailed plain text covering what the tool does, when it should be used and how it behaves. The `input_schema` is a JSON Schema object that defines the parameters the tool expects.

```json
{
  "name": "get_weather",
  "description": "Get the current weather in a given location",
  "input_schema": {
    "type": "object",
    "properties": {
      "location": {
        "type": "string",
        "description": "The city and state, e.g. San Francisco, CA"
      },
      "unit": {
        "type": "string",
        "enum": ["celsius", "fahrenheit"],
        "description": "The unit of temperature, either 'celsius' or 'fahrenheit'"
      }
    },
    "required": ["location"]
  }
}
```

In this definition, `location` is required, while `unit` is optional and limited to two values.

Of the three fields, the description matters most for tool performance, and it should be extremely detailed. A strong one states the tool's purpose, the situations that call for it and those that don't, the meaning and effect of each parameter, and any important caveats or limitations.

Some tools are hard to convey in prose alone, such as those with nested objects, optional parameters or format-sensitive inputs. For these, consider adding an `input_examples` field to the definition. Its value is an array of sample input objects, and each sample must be valid against that tool's `input_schema`.